A photo-archive tool asks its agent vaguely to "tidy things up", and the server refuses the agent's attempt to delete duplicate thumbnails. The developer does want those files gone and wonders where stating so would matter.

Under the `auto` permission policy in Claude Managed Agents, the server evaluates each tool call and treats session content as material to assess, not as instructions to follow. Two places count as the developer's intent: text posted in `user.message` events, and the description of a `user.define_outcome` event. What is written there can lead the server to allow a call it would otherwise deny.

The developer can therefore say in a `user.message` that duplicates in the thumbnails folder should be deleted. This is no guarantee, because some calls are evaluated as high-risk regardless, and the client cannot override a server denial.